**Q: I'd like to wipe everything Claude Code has stored on my Linux laptop, settings and cached data too. Which files do I delete, and will I lose anything important?**

You will lose a lot, so decide first. Removing Claude Code's configuration files deletes all your settings, allowed tools, MCP server configurations, and session history.

On macOS, Linux, or WSL, remove user settings and state with:

```bash
rm -rf ~/.claude
rm ~/.claude.json
```

Project-specific settings are removed from inside the project directory:

```bash
rm -rf .claude
rm -f .mcp.json
```

The VS Code extension, the JetBrains plugin, and the Desktop app also write to `~/.claude/` and recreate it the next time they run. For a complete removal, uninstall those before deleting the files.